Emergent, which builds autonomous coding agents, faced three critical technical challenges with language models, as Anthropic's case study describes. First, models forgot instructions within the same session, ignoring formatting requirements minutes after they were specified. Second, they wrote partial code with comments like "rest remains the same," which made the output unusable for actual development. The most problematic was the third: agents needed to execute hundreds of terminal commands, and models consistently failed to maintain correct syntax and parameter ordering.